`build-zoom-rest-api-app` is the Zoom REST API reference skill in the partner-built Zoom plugin, a Claude plugin kept in Anthropic's knowledge-work-plugins repository on GitHub. For people new to the API, it lays out a Quick Start Path of seven steps in a fixed order:

1. Run preflight checks first, using `RUNBOOK.md`.
2. Understand the API design.
3. Set up authentication.
4. Create a first meeting.
5. Handle rate limits.
6. Set up webhooks.
7. Troubleshoot issues.

Each step links to a file inside the skill that holds the detail.